**I've managed engineering teams for a while, so I want to know what changed day to day. My understanding is that Travelers' developers are committing more often and merging faster. Right?**

That matches what Anthropic's Travelers case study reports. It describes three changes among Travelers teams: they are writing more code, they are committing code more frequently, and they are merging code into Travelers' environment faster. For the third change, the case study gives a number among its headline results, a 50% reduction in time to merge code. The statements about more code and more frequent commits come without figures. These outcomes are reported alongside Travelers' use of Claude Code for code generation and analysis, documentation, and testing.